A developer who opens a GitHub pull request often has follow-up work: reviewers ask for changes, a check fails, or a merge conflict appears. Claude Code has an agent for this work. It answers review feedback by pushing commits, and it makes an attempt at failing checks and merge conflicts. The agent covers pull requests that you opened yourself, provided the repository has it turned on. Its name is PR Steward.